A new hire at an engineering consultancy, Joel, asks Claude Code for `claude-opus-4-8` and reads this instead:

```text
Model "claude-opus-4-8" is restricted by your organization's settings. Using claude-sonnet-4-6 instead.
```

He wonders whether he mistyped something. He did not; the notice reflects a decision by his organization. Either an organization admin disabled the model in the claude.ai admin console, or managed settings exclude it. Managed settings can do so in two ways: an `availableModels` allowlist that leaves the model out, or a `deniedModels` list that names it.

The second half of the notice tells Joel which model the session uses instead, here `claude-sonnet-4-6`. He can run `/model` to choose among the models his organization allows, or ask the admin to enable the restricted one.